**Three things that can demand a newer Claude Code**

An older Claude Code version can be rejected by a model, by auto mode or by an organization, and the request error shows which one set the requirement.

- A model: `Claude Code ... does not support this model; version ... or newer is required`
- Auto mode: `Auto mode needs a newer version of Claude Code`
- An organization: `Claude Code ... or later is required for your organization`, or `Claude Code ... is older than the minimum version required by your organization's policy`